**How to run a monthly caching and cost review for a Claude organization (set up in September 2025)**

This routine pairs four Claude Platform releases from August and September 2025 with the review step that each one supports.

**Step 1: Pull the organization's numbers.** Have an administrator's script call the Usage and Cost API. Released on August 18, 2025, it let administrators monitor organization usage and cost data programmatically. To label the report, use the Admin API endpoint added the same day, which retrieved organization information.

**Step 2: Look at trends in the Console.** Open the Usage page at `console.anthropic.com/settings/usage`. Rate limit charts appeared there on September 5, 2025, and they tracked two things over time: API rate limit usage and caching rates. This step is visual, unlike the others.

**Step 3: Revisit cache duration.** If the caching rate prompts a discussion, check whether any team ruled out the 1-hour cache duration because it needed a beta header. That requirement for prompt caching was lifted on August 13, 2025.

**Step 4: Add Claude Code.** For developers' use of Claude Code, query the Claude Code Analytics API, launched on September 10, 2025. It gave organizations programmatic access to usage metrics that included productivity metrics, tool usage statistics, and cost data. The figures were aggregated daily, so build this part of the report from days.

Cost data shows up in both step 1 and step 4. Keep the columns labeled by origin: one comes from the Usage and Cost API and describes the organization's usage and cost, and the other comes from the Claude Code Analytics API and concerns Claude Code.